Posting under a nickname in a hobby robotics forum, Jorge wants to link a Claude Code session showing how he tuned a motor controller. He is on an Ultra plan and would rather keep using the nickname than have his account name attached.

The sharer's display name appears on a shared Claude Code cloud or Remote Control session. On Max, Ultra and Pro plans it can be hidden by turning off the **Show your name** toggle. Jorge goes to **Settings > Privacy** on claude.ai and clicks **Manage** next to **Shared Code sessions**.

The same place holds the **Require repository access to view your shared sessions** toggle, which is off by default and, when on, limits shared cloud sessions to recipients with access to each session's private repositories. People without that access may still be able to open a Remote Control session's link.